**Once a prior consent is picked as the model, what does the claude-for-legal written-consent skill take from it?**

The skill, part of the corporate-legal plugin in Anthropic's claude-for-legal repository, tells Claude to read the selected consent and extract four elements: the resolution language, the recital structure, the authorization language, and any specific conditions or carve-outs. Claude is then told to compare the earlier action with the current one and note any differences that will need to be updated in the draft. Both tasks close Step 2, the precedent search that runs when a consents repository is connected, and they precede drafting in the house format in Step 3.